The address pin.makebox.ai is where the connector in the MakeBox for Pinterest plugin connects. That plugin, found in the Claude marketplace, is used to create, publish and schedule Pinterest Pins from Claude, and its listing gives this address under "What's included". The entry that reads "Connects to pin.makebox.ai" is the connector named Makebox Pinterest.